To make custom frames act as a virtual camera in a Zoom Video SDK session on Windows, an application has to give the SDK an object that supplies those frames. The Zoom plugin's Send Raw Video example (partner-built, in the anthropics/knowledge-work-plugins repository) does this in three steps. It fetches the video helper and gives up when it is null, builds a `VideoSource` that implements `IZoomVideoSDKVideoSource`, and registers that object. Any return value other than `ZoomVideoSDKErrors_Success` is printed as a failure. The registering call is `setExternalVideoSource`.

```cpp
void StartVirtualCamera() {
    IZoomVideoSDKVideoHelper* videoHelper = sdk->getVideoHelper();
    if (!videoHelper) return;

    VideoSource* videoSource = new VideoSource();
    ZoomVideoSDKErrors err = videoHelper->setExternalVideoSource(videoSource);
    if (err != ZoomVideoSDKErrors_Success) {
        std::cout << "setExternalVideoSource failed: " << err << std::endl;
        return;
    }
    videoHelper->startVideo();
}
```